**Four skills compared: how LinkedIn Posts Skills - Automations.app treats claims**

Several skills in LinkedIn Posts Skills - Automations.app, a plugin on the Claude marketplace, are described in its listing with an explicit limit on what a post may claim. The table sets four of them side by side.

| Skill | What it produces | What it rests on | Stated limit |
|---|---|---|---|
| `linkedin-evidence-case-study-post` | A truthful case study or results post | Permission-cleared evidence | Includes a baseline, denominator and bounded conclusion |
| `linkedin-founder-point-of-view` | An evidence-led thought-leadership post for a personal profile | The author's real experiences or opinion | Opinion is clearly attributed |
| `linkedin-link-commentary-post` | Commentary on a linked item | A real article, resource or news item | Separates the item's facts from the author's analysis and verifies the destination |
| `linkedin-neutral-poll-post` | A neutral organic poll and accompanying text | A professional question to explore | Does not treat a convenience sample as representative research |

The limits address different kinds of claim. A results post reports figures, so it states the baseline they are measured from and the denominator they are counted against, and it keeps the conclusion bounded. A founder's post speaks from a personal profile, which is where real experience and attributed opinion apply. Commentary mixes two voices, the linked item's and the author's, and the skill marks which is which. A poll gathers answers from a convenience sample, meaning the people who were easy to reach and chose to respond, so the poll skill uses it to explore a question and avoids presenting it as representative research.